**Q: On Windows I always hit the X to shut the Claude Science desktop app. That fully quits it, right?**

No, closing the window leaves Claude Science running. An icon stays in the notification area of the Windows taskbar, and clicking that icon brings the window back. To stop the app, open the icon's menu and choose **Quit Claude Science**.

That behavior belongs to the standalone Claude Science desktop app for Windows, which has since closed. Access to it ended on December 16, 2026, or January 8, 2027 for Enterprise, and Claude Science is now in Claude. Saved work can be added to Claude at claude.ai/move-claude-science.